**New to streaming on the Claude API. What text should I expect in `thinking_delta` events?**

That is set by the thinking `display` value in your request. A thinking block holds either reasoning or one progress update, and each value fills the deltas differently:

| `display` | Content of `thinking_delta` events |
| --- | --- |
| `"summarized"` | Summary text, which some models send only after reasoning ends |
| `"omitted"` | An empty string, sent in one event or more |
| `"updates"` | Text for progress update blocks, an empty string for reasoning blocks |
| `"titles"` | A single thinking title per event that has text |

Note that `"omitted"` still produces at least one `thinking_delta`, so your handler has to accept these events even when you asked for no thinking text.